**Q: Sentence length limits for student text in `k12-check-for-understanding`?**

Anthropic's skill gives Claude approximate lengths by grade band for the math items that students read:

- K–2: about 8 words
- Grades 3–5: about 12 words, with at most one subordinate clause
- Grades 6–8: about 15 words
- Grades 9–12: the length comes from the mathematics

Every band shares the same style rules: one idea per sentence, actor first, present tense and no idioms. When a sentence runs past its band, the skill treats it as carrying something the mathematics didn't ask for, and Claude is told to split it. The skill adds that a familiar context costs no reading, while an unfamiliar one has to be understood first.